**Why was my Claude Tag pairing code rejected?**

*Our Slack admin got a code from Claude this morning and I pasted it on the setup page after lunch. The console says the claim code is invalid, expired, or already used. I'm sure nobody else touched it.*

A gap that long is enough to explain it. A pairing code, which links a Slack workspace to a Claude organization, expires 15 minutes after Claude posts it. Each code also works only once. The console shows that one message for three situations: the code was already redeemed, it timed out, or it came from a different workspace. Ask the admin for a fresh code with `@Claude connect` and paste it immediately.